A lookup of specific files on the Claude API's beta Files API can return fewer metadata objects than the number of IDs requested, with no error to signal the gap. That happens when an ID matches no visible file, which includes a file that has been deleted. Comparing the requested IDs with the `id` values in the returned `data` array shows which ones were dropped. This silent omission is how `GET /v1/files` (List Files) treats its `ids[]` query parameter.